A data engineer gave Claude Code an objective to work toward, and it now depends on a slow job running in the background. She stepped away, and on return found new turns in the conversation that she never prompted.

These are goal check-ins. While background work keeps an active goal waiting, Claude Code asks Claude to check on that work. Each idle check-in is a new turn that reads the full context, so the cost grows with the length of the conversation. There is a cap: at most three check-ins per goal between her prompts.

If she would rather look at the job herself, she can turn check-ins off by setting `CLAUDE_CODE_GOAL_CHECKIN_MINUTES` to `0`.